Turning agents from one-off helpers into capable systems that compound across an organization depends, on one account, on a loop designed in from the beginning. The loop captures signals from human feedback and converts them into skill updates, meaning edits to the files an agent looks up while doing its job. With that in place, the claim goes, an agent improves over time whatever task it performs. The claim is Michael Segner's, made in his article "How Warp builds self-improving agents on Claude."